`refusal`, as the `stop_reason` of a response, ends the useful life of a Claude message thread (the Messages API beta with header `message-threads-2026-08-12` that stores a conversation server-side). Don't pass that response's `id` as `previous_message_id`. Build the next request from your own copy of the conversation, omit or rephrase the turn that led to the refusal, and send it with `"thread": {"type": "create"}`, `system` and `tools`. Code that uses the SDK's thread helper gets this behavior from the helper.